`crm-autopilot`, a skill in Anthropic's small-business plugin, has a firm rule for cases where the right HubSpot deal can't be resolved: "Ask. Never create a deal on behalf of the owner." Claude is to report that no matching open deal was found, list existing deals as options, and ask which one to log the activity to. It also offers the owner the choice of skipping the logging for now.